Priya maintains a small add-on for Claude Code that lists her team's open bugs, and she wants that list in its own area of the screen that she can show and dismiss from code. A mod (a plugin whose JavaScript hooks can draw in Claude Code) does this with a pane, which is a sidebar beside the transcript in a wide fullscreen terminal or a framed region above the prompt otherwise.

She picks a name and opens the pane with `$.ui.open`, then passes the same name to `$.ui.close`:

```javascript
await $.ui.open({ id: 'hello-tabs', title: 'Hello tabs', focus: true })
await $.ui.close({ id: 'hello-tabs' })
```

The `id` is the pane's name, and her `ui.render` hook checks for it before drawing the contents. Names can collide: when a different mod already has a pane open under the same `id`, `$.ui.open` rejects.